**What if the work item has no secret?**

*My own launcher starts the self-hosted Managed Agents worker. If the work item arrives without its secret, I figure the session just carries on minus memory, right?*

It fails instead. In Claude Managed Agents (beta), a worker with memory support enabled won't run a session without its attached memory stores. When the session has stores and the work item comes with no `secret`, the work item fails. In C# and Go the field is named `Secret`.

Since your code launches the worker, forward the work item's secret to it. That is one of the requirements for using memory stores in a self-hosted sandbox.